**Questions and answers about the Wolfram MCP Server**

*Where is it found?*
It is offered through the Wolfram listing in the Claude Marketplace (claude.com/marketplace), from which it can be added to Claude. The listing appears under the tagline "Inject precise, real-time computation and knowledge".

*Which kinds of task does the listing mention?*
Three examples are given. One is mathematical: solving complex differential equations. Another comes from chemistry: analyzing chemical structures. The last concerns data: querying real-time socioeconomic data.

*How does a question get answered?*
By the listing's account, a user first submits a query. The large language model (LLM) then works with Wolfram to convert that query into Wolfram Language so that it can be evaluated precisely. The exact results of the evaluation are built into the response that the LLM gives back.

*What does the listing promise about the results?*
It says the server ensures the AI has the "computational brain" necessary to deliver "verified, high-level technical results that can be trusted". That wording is the Wolfram listing's claim about its own product.

*How many tools come with it, and what are they called?*
There are three. In the listing's order they are `WolframContext`, `WolframLanguageEvaluator` and `WolframAlpha`. Each name begins with "Wolfram" and is written as a single word without spaces.